One shared client handles every Claude call in a Java app for community-garden volunteers. Most calls power casual chat, but one produces the monthly newsletter draft, and the developer wants that single reply type-checked as it arrives. His workaround is a second client kept around just for that call.

He can drop it. The Anthropic Java SDK offers response validation, an upfront check that the response is completely well-typed, as a per-request setting. He passes a `com.anthropic.core.RequestOptions` object as the second argument to `create`:

```java
import com.anthropic.core.RequestOptions;
import com.anthropic.models.messages.Message;

Message message = client
    .messages()
    .create(params, RequestOptions.builder()
        .responseValidation(true)
        .build());
```

`client` is the shared `AnthropicClient`, and `params` is the newsletter's `MessageCreateParams`. The chat calls keep the default behavior, in which a mismatched type raises `AnthropicInvalidDataException` only when code directly accesses that property.